**Seeing Claude calls in a request timeline**

A backend engineer at a logistics firm wraps every Claude call in hand-written timers, because his monitoring timeline shows a blank gap whenever his Go service waits on the API. He wants those calls to appear beside his database and HTTP steps.

The Anthropic Go SDK covers this natively. Version 1.81.0 (2026-10-14) added support for OpenTelemetry tracing, which records work as spans, the timed steps that make up a trace. The condition is that the app registers a global tracer provider. If it does, the SDK creates spans with that provider after the upgrade, and they are exported with the rest of the app's traces. Requests also get trace context headers from the global propagator.

He upgrades to 1.81.0 or later and keeps his global provider registered. Should he want it off, he passes `option.WithoutOpenTelemetry()` to the client or sets `ANTHROPIC_OPEN_TELEMETRY=false`.